**When the Claude account login is forgotten at every launch**

A login that disappears each time the browser or the add-in is opened usually points to storage that is not being retained. For Claude for M365, the storage holding the Claude account sign-in can be lost in several ways, so troubleshooting should cover each one. Check whether third-party storage is blocked, whether the browser is Safari, whether the window is a private one, whether site data is cleared when the browser exits, and whether desktop profile cleanup is in effect.